**Matching a complaint to the moment the agent stopped**

A user of a recipe-planning app reports that the agent quit halfway through a weekly menu. The developer suspects the user tapped cancel. Her audit table is keyed on event ID, though, and it shows no row for the cancellation.

The app runs on Claude Managed Agents, where cancel sends a `user.interrupt` event. In the current implementation, interrupt events may have empty IDs, so an ID-keyed table can lose them. The way to place one is its `processed_at` timestamp plus the IDs of the events around it. Listing the history with the Python SDK shows the sequence:

```python
for ev in client.beta.sessions.events.list(session_id=session_id):
    print(ev.processed_at, ev.id, ev.type)
```

One case leaves nothing to find. An interrupt sent while the session is paused at its budget cap (its spending limit) is never persisted, so no timestamp or neighbor will reveal it.